**The `/memory` auto memory toggle in background and nested Claude Code sessions**

The auto memory toggle in `/memory` works in one direction only in two kinds of Claude Code session: a background session, and a session that another Claude Code session started, for example when Claude runs `claude` through its Bash tool. There it can turn auto memory off but not on. While auto memory is off, the toggle reads:

```text
off · can't be turned on here; use a session started outside Claude Code
```

To re-enable it, run `claude` directly in your terminal and use the toggle in that session.